Maintainers of an open-source documentation generator want their GitHub Actions workflow to administer their Claude organization. To avoid thinking about branches, one proposes letting anything in the repository qualify with `repo:my-org/my-repo:*`.

That pattern is dangerous on a Workload Identity Federation rule with the `org:admin` scope. The rule's `subject_prefix` decides which workload identities match, and it is an exact match unless it ends in `*`. The trailing wildcard also matches `pull_request` runs, including those triggered from forks. Anyone who can open a pull request against the repository could then mint an `org:admin` token, which grants access to the whole organization.

The rule should name a single exact identity. For GitHub Actions, that means pinning the subject to a protected branch:

```text
repo:my-org/my-repo:ref:refs/heads/main
```

Since this value has no trailing `*`, only that exact subject matches.